On his first week at a logistics firm, a junior analyst wonders when a quick survey of a dataset is worth doing instead of going straight to his manager's question. The explore-data skill, part of the data plugin in the anthropics/knowledge-work-plugins repository, names four occasions for its use. The first is encountering a new table or file. The second is checking null rates (how often a column has no value) and column distributions. The third is spotting data quality issues such as duplicates or suspicious values. The fourth is deciding which dimensions and metrics to analyze, where dimensions are categories for grouping or filtering and metrics are quantities to measure. His unfamiliar shipments table fits the first occasion, and his uncertainty about what to group by fits the fourth, so `/explore-data` applies on two counts.